**No wildcards and no default role when strangers can get tokens**

Outsiders can hold tokens from a provider that serves every customer under a single issuer URL. A self-hosted Claude Managed Agents server should then admit only exact, quoted values that belong to your own callers, with no `*` or `?`. Name the claim that holds them in `groups_claim`, put each value in `roles` as a `group`, remove every other entry, and don't set `default_role`.

```yaml
groups_claim: repository_owner_id
roles:
  - group: "<your value>"
    role: user
```

When your own authorization service replaces the built-in roles, `roles` goes unread, so refusing outsiders falls to that service.